**Sizing a request when part of the output is hidden**

Estimating output from the length of the visible reply undercounts once Claude thinks, meaning it reasons before answering. Those reasoning tokens draw on the same allowance as the answer, so a Messages API request has to budget for the two together. The allowance is the `max_tokens` parameter. A working set of Python SDK arguments for Claude Opus 5.6 is:

```python
model="claude-opus-5-6",
max_tokens=16000,
thinking={"type": "adaptive"},
```